# Questions and answers: access, billing and support on Claude Models on Google Cloud (Anthropic managed)

**Where do requests go?**
They go to the host `claude.googleapis.com`. The Python SDK client `AnthropicGoogleCloud` combines your project, location and workspace ID into the base URL `https://claude.googleapis.com/v1/projects/{project}/locations/global/workspaces/{workspace}/invoke`.

**Who rejects a caller without permission?**
Google Cloud does, with HTTP 403. On the project you call, `claude.googleapis.com` must appear in the output of `gcloud services list --enabled --project=my-project-id`, and the account needs `roles/claude.user` or `roles/claude.admin`. Recent grants and recently enabled services can take a moment to apply, so a 403 that follows two passing checks deserves a short wait and a retry.

**Do I need an API key or credit?**
No API key is involved, and billing runs through Google Cloud. When a Claude API sample or course tells you to get a key, store one or check for credit, skip that step.

**How does Claude Code authenticate?**
Claude Code 2.1.307 or later uses Application Default Credentials, the sign-in made with `gcloud auth application-default login`. Sign in with the account that holds `roles/claude.user`. An Anthropic account plays no part: you needn't log in to one or out of one, and course steps that do so can be skipped.

**How is Claude Code usage charged?**
It is billed through Google Cloud Marketplace, the same way as every other request to this service.

**Whom do I contact about models, API errors or rate limits?**
Anthropic Support covers Claude itself, models and API errors included, and it is also the contact for rate limits.